For Zoom to send webhook notifications, a subscription has to state where they go and which event types it covers. The destination must be an HTTPS endpoint that is publicly accessible, and it is given in `notification_endpoint_url`. The event types, such as `meeting.started` or `recording.completed`, are listed as an array in `events`. The partner-built Zoom plugin's subscriptions reference, in Anthropic's knowledge-work-plugins GitHub repository, marks both settings as required.